**Why Claude Code may plan with Sonnet instead of Opus**

Once a Claude Code conversation goes past 200K tokens, or in a setup where Opus isn't allowed, planning can be done by Sonnet. A notice has flagged this since version 2.1.361 on January 6, 2027. Both the behavior and the notice apply to `opusplan`, so seeing the message points to one of those two conditions.